At a research consultancy, each project pulls from different websites, and Fatima is tired of approving new addresses one at a time. She owns the firm's Claude Team organization and asks whether Claude's code can simply reach anything online.

The broadest network setting for code execution and file creation is **All domains**, which Team and Enterprise owners choose in **Organization settings > Capabilities**. It gives Claude full internet access, with the exception of domains on Anthropic's legal blocklist.

All domains offers maximum flexibility for file creation and analysis tasks, and it is also the riskiest option. Fatima should review the security considerations before enabling it. One known risk with network access enabled is that prompt injection or other attacks could theoretically trick Claude into sending data to external servers.